**Q: I'm setting per-key rate limits on the LLM gateway that our Claude Code users go through. I assumed a `429` ends the request on the client side. Is that safe to plan around?**

No. Claude Code automatically retries temporary `429` responses, the status for too many requests, and it does the same for other transient failures. A request that fails temporarily can therefore reach the gateway again under the same developer key without the developer doing anything. Account for those automatic retries when you size each key's rate limit, instead of counting only first attempts.